A brand designer working on a household assistant is deciding whether every user should hear the same generic voice or a voice they come to know as their own. Hume AI, which builds the Claude-powered EVI voice platform, sees personalization as key to building trust, according to Anthropic's case study on the company. Founder Alan Cowen said, "People will need their own personal AIs." He argued that from a psychological perspective it makes sense for such an AI to have a recognizable voice: "You recognize this AI as your personal AI based on its voice, and there's a big psychological impact of that." Cowen's view supports the second of the designer's two options.